**Q: Claude saved a draft in my mailbox, and now Outlook refuses to open it from the add-in. What does the add-in do next, and what does it report?**

After you press Open and Outlook refuses, Claude for M365 asks Microsoft Graph whether that saved draft still exists. What gets reported depends on the reply.

If Graph says that the draft is gone, both the metric that counts the press, which goes to Anthropic, and usage events say so.

If Graph doesn't say that the draft is gone, the metric records one of two outcomes: Graph said that the draft still exists, or the add-in couldn't find out. That label is on the metric alone, and usage events and diagnostic traces don't include it.